A video-streaming company calls Claude through Claude Platform on AWS, and several services assume IAM roles to do so. Anthropic flags a message, and the record names a role session called `alice-batch`. An engineer is ready to conclude that Alice sent it.

The record needs a closer reading. With the Safety Cases API (beta, part of the Compliance API), a flagged message read on Claude Platform on AWS reports its sender in `actor` as a `federated_actor`, which names the AWS caller.

Two fields matter. `provider.signed_principal` holds the IAM principal's ARN, and AWS signs it. `subject` holds the caller's identifier. When `subject` is a role session's ARN, the caller might have chosen the session name, so `alice-batch` could be a self-selected label. The engineer can use the signed ARN to identify the principal, then use the company's own message ID logs to find who wrote the prompt.